A ski resort's pricing assistant answers questions about lift-ticket sales, and its arithmetic currently runs in hand-written helper functions. The developer would like Claude to run code for those calculations instead. The organization already has legacy zero data retention (Legacy ZDR), and the requests would still go to `/v1/messages`, so the change looks neutral for retention.

It is not neutral. The feature in question is code execution on the Claude API, and Legacy ZDR does not cover it. Legacy ZDR applies to the Claude Messages and Token Counting APIs only for eligible features, and a feature marked "No" in the feature eligibility table is excluded even when it uses `/v1/messages`. Code execution is one such feature. If these requests have to stay under Legacy ZDR, the developer keeps the calculations in the resort's own helper functions.